During a live demo of her SQL-explainer CLI, Hana noticed that Claude's answer showed up in lurches, although her Python code was streaming. She had written `print(text, end="")` and was about to blame the network.

The missing piece was one argument. When printing streamed Claude API output in Python, always flush it, so each token is shown immediately. `flush=True` does that, and `end=""` keeps the chunks joined with no line break between them:

```python
with client.messages.stream(
    model="claude-opus-5-6",
    max_tokens=64000,
    messages=[{"role": "user", "content": "Explain a LEFT JOIN"}]
) as stream:
    for text in stream.text_stream:
        print(text, end="", flush=True)
```

`text_stream` is the SDK's iterator over text chunks. The same `print(text, end="", flush=True)` line applies in the async form, where the loop becomes `async for text in stream.text_stream:` inside an `async with async_client.messages.stream(...)` block.